Four hundred card images were rendered, and then they were gone. The agent at a board game publisher had been writing them to `/tmp` before assembling a print-ready PDF, and a little over an hour into the turn it found nothing there.

The publisher runs self-hosted Claude Managed Agents on Docker Compose. There, as on Kubernetes, a sandbox stops after about 1 hour and the turn moves to a new one. Files in `/tmp` are lost in that move. Files in `/workspace`, the agent's working directory, are kept.

The fix is an instruction to render under `/workspace`, for example into `/workspace/cards`. One detail needs handling: whatever the interrupted tool call left in `/workspace` is kept too. A render stopped partway may leave an incomplete image behind, so the agent should check existing files before trusting them.